`strictKnownMarketplaces`, the marketplace allowlist in Claude Code managed settings, matches marketplace sources. It doesn't restrict the individual entries inside a marketplace that it allows. To block a single plugin from an allowed marketplace, set that plugin to `false` in the managed `enabledPlugins` key:

```json
{
  "enabledPlugins": {
    "deploy-helper@your-marketplace": false
  }
}
```